**An Admin API key does not work for listing workspace service accounts**

Someone who holds only an Admin API key cannot use it to see which service accounts are members of a workspace, because that credential is refused for the call. The accepted credential is an OAuth access token scoped to `org:admin`. This rule applies to `GET /v1/organizations/workspaces/{workspace_id}/service_accounts` in the Claude API, the beta organization endpoint called List Service Account Workspace Members.